The history of an Amazon Bedrock memory store can be read from Terraform at three points: its creation, its most recent change and its archiving. The archive time stays null for a store that has not been archived. Archiving also sets the last-changed time, though on the first occasion only. In the Anthropic Terraform provider these times are the read-only attributes `created_at`, `updated_at` and `archived_at` of `anthropic_beta_bedrock_memory_store`.